Tomasz handles software purchasing for a logistics company. A developer has asked him whether their plan lets Claude Code turn a session into a shareable web page, and whether colleagues who only want to read the page need to install anything.

The feature is called artifacts: live, interactive pages that Claude Code builds from a session's work. At its launch on June 18, 2026, Anthropic made artifacts available in beta to Claude Team and Enterprise organizations, so Tomasz's first check is whether the company is on one of those two plans. The developer could use the feature from the Claude Code CLI, which is the command-line interface, or from the desktop app. For the readers the answer is simpler, because the pages were viewable in any browser. Viewers did have to be authenticated members of the organization.